**Switching models while tools stay on your servers**

Moving from `claude-haiku-4-5-20251001` to `claude-haiku-5-5`, or from `claude-sonnet-5-6` to `claude-opus-5-6`, is not an environment setting when your own servers run the tools for Claude Managed Agents (beta). All four models work in that setup, as do `claude-fable-5-2`, `claude-mythos-5-2` and every other Claude model that Managed Agents offers. With a self-hosted sandbox, meaning a `self_hosted` environment served from your infrastructure, the resource on which you set the model is the agent.